`to_json` was implemented for the base model of the Anthropic Ruby SDK (anthropic-sdk-ruby) in version 0.1.0-alpha.1, released 2025-04-08. That alpha also implemented unions, which are types that can take one of several forms. Two client features came in the same release: support for rightward assignment, the Ruby syntax that assigns with `=>`, and improved `.inspect` output.